At a housing legal aid clinic, the supervising attorney worries that letting volunteers draft tenant letters with Claude could slide into software acting as the lawyer. She asks whether AI needs a whole new rulebook.

Anthropic's position is that it calls for familiar duties. Keeping a lawyer in the loop, checking Claude's output against primary sources and documenting AI use are the same supervision and competence duties that apply to any tool. According to Anthropic, that posture also keeps the work on the right side of unauthorized-practice questions, which are surfacing where people use AI tools in place of a lawyer rather than under one.

For the clinic, the attorney directs each letter, treats Claude's text as her draft, verifies it and records the AI use. Anthropic offers this as its perspective, not legal advice, and the answer depends on jurisdiction.